**My search agent in Ruby keeps piling up context. Can I summarize the history once it gets big, and will my check fire twice?**

Yes to the first, no to the second. With the `compact-2026-09-04` beta, the Anthropic Ruby SDK's beta tool runner can compact the conversation (replace its messages with a summary) whenever input tokens pass a threshold you pick. Here `search_docs` is your own tool:

```ruby
runner = client.beta.messages.tool_runner(
  model: "claude-sonnet-5-6",
  max_tokens: 1024,
  betas: ["compact-2026-09-04"],
  messages: [{role: "user", content: "Find every page that mentions rate limits."}],
  tools: [search_docs]
)

runner.each_message do |message|
  runner.compact_before_next_turn if message.usage.input_tokens > 100_000
end
```

The compaction response also passes through your block, but calling `#compact_before_next_turn` while handling that message does nothing, so the threshold won't trigger a second compaction.